**Skills, hooks, and MCP connections set up by prompt in Claude Code**

Skills, hooks, and MCP connections can each be set up by asking Claude Code in plain language. A skill captures a recurring task and runs as a `/command`:

```text
create a /precommit skill for this project that runs the linter and tests, then drafts a commit message
```

A hook handles repeat behavior:

```text
write a hook that runs prettier after every edit to a .ts or .tsx file
```

MCP, an open standard, connects a tool:

```text
connect our error tracker via MCP so you can read its stack traces directly
```